A documentation bot adds a summary to the top of every Python module in a repository. One day Claude asks to add text at line 0, and the developer's validation rejects the request on the assumption that the lowest legal number is 1.

The request was valid. In the `insert` command of the Claude API's text editor tool (`str_replace_based_edit_tool`), `insert_line` is the line number after which the text is placed. A value of 1 puts the text below the first line, and 0 puts it at the beginning of the file, which is what a module docstring needs:

```json
{
  "command": "insert",
  "path": "primes.py",
  "insert_line": 0,
  "insert_text": "\"\"\"Module for working with prime numbers.\"\"\"\n"
}
```

The bot's handler should accept `insert_line: 0` and write `insert_text` ahead of the existing first line of the file at `path`.